**House style guide: rules for TypeScript files that call the Claude API**

**Rule 1. Import the client one way.** The dependency is `@anthropic-ai/sdk`, installed with `npm install @anthropic-ai/sdk`. `Anthropic` is the package's default export, so the line has no braces:

```typescript
import Anthropic from "@anthropic-ai/sdk";
```

**Rule 2. Start from the empty constructor.** `new Anthropic()` resolves credentials from the environment and is the preferred form for local development. It can draw on three things: the variable `ANTHROPIC_API_KEY`, the variable `ANTHROPIC_AUTH_TOKEN`, or a profile that `ant auth login` created. With those available, API keys are not hardcoded.

**Rule 3. Give a reason for each constructor option.** Two options have a defined purpose:

```typescript
// A specific key must be injected
const keyed = new Anthropic({ apiKey: "your-api-key" });

// The key is not scoped to one workspace
const scoped = new Anthropic({
  defaultHeaders: { "anthropic-workspace-id": "wrkspc_..." },
});
```

The `apiKey` option is reserved for programs that have to supply one particular key. The `anthropic-workspace-id` header belongs in `defaultHeaders` when the key in use is not tied to a single workspace.

**Rule 4. Keep `__dirname` out of ES module files.** Scripts often load prompts or images from disk before sending them to Claude. In an ES module (ESM), neither `__dirname` nor `__filename` is defined, and using either one throws at runtime. A line such as `path.join(__dirname, "prompt.txt")` stops the program with `ReferenceError: __dirname is not defined`. Reviewers reject `path.join(__dirname, ...)` in any ESM `.ts` file and ask for a directory derived from `import.meta.url` or a bare relative path.